Ahmed oversees operations for a group of veterinary clinics. One clinic is opening, another is closing for renovation, and a third has been sold. He wants to know whether Claude can put sites under protection, suspend or end that protection, and pull up the related reports.

The Local Falcon plugin in the Claude marketplace has a set of tools that carry the name Falcon Guard. Four are named for changing what is protected:

```
addLocationsToFalconGuard
pauseFalconGuardProtection
resumeFalconGuardProtection
removeFalconGuardProtection
```

Two others concern Guard reports:

```
listLocalFalconGuardReports
getLocalFalconGuardReport
```

Judging by the names, the add tool fits Ahmed's new clinic, pause and resume fit the renovation, and remove fits the clinic that was sold. The four action tools use `FalconGuard` without the word `Local`, while the two report tools use `LocalFalconGuard`.